**Q: A coworker says every Claude Code GitHub Action workflow must have `anthropic_api_key`. True?**

Not always; it depends on how the workflow reaches Claude. The `anthropic_api_key` input holds a Claude API key, and the rules are these:

- **Claude API:** the input is required, unless you authenticate with `claude_code_oauth_token` or with workload identity federation.
- **Amazon Bedrock, Google Cloud's Agent Platform, or Microsoft Foundry:** you don't need it.
- **LLM gateway:** put the credential in the `env` block of the step.

When you do use the key, store it as a GitHub Secret and never commit it to the repository:

```yaml
anthropic_api_key: ${{ secrets.ANTHROPIC_API_KEY }}
```